`GET /v1/organizations/analytics/skills` is the Get Skill Usage endpoint in the organization analytics part of the Claude API. A call to it returns usage broken down per skill, covering a given day. The results are paginated with a cursor, meaning a marker that lets a client continue from where the previous page of results ended. The request line looks like this:

```
GET /v1/organizations/analytics/skills
```